# Troubleshooting effort settings on Claude Sonnet 5.5

The `effort` parameter determines how much thinking, tool calling and self-verification a Claude model does. Claude Sonnet 5.5 defaults to `high` on the Messages API. The symptoms below appear after moving away from that default or while testing alternatives.

## The model keeps reviewing after the task is done

**Cause:** at `xhigh` and `max`, Claude Sonnet 5.5 can launch review rounds of its own once it finishes a task. Those rounds consume additional time and tokens.

**Fix:** open the Prompting Claude Sonnet 5.5 guide, copy the prompt under "Thoroughness at `xhigh` and `max` effort", and add it to your system prompt. It keeps that work on the task.

## Coding pass rate fell after switching to `medium`

**Cause:** on long-horizon coding, effort buys real accuracy. In Anthropic's measurements on a SWE-bench Pro subset (2 runs each), Claude Sonnet 5.5 lost about 7 points at `medium` relative to `high` while costing about 59% as much per task. An internal agentic-coding benchmark (1 attempt per task) gave 62.7% at `medium` and 77.8% at `high`.

**Fix:** if outcomes are checkable, run tasks at the lower setting and re-run only the failures at higher effort, which converts the tradeoff back into a saving. Each first-pass failure then takes two runs' worth of wall-clock time.

## Cost figures from an effort test look distorted

**Cause:** top-level effort was changed partway through a session. That change invalidates the prompt cache, so the levels are no longer compared on equal terms.

**Fix:** rerun the test with a separate session for every effort level.